Femi is connecting a model to his school district's staff directory, which has thousands of entries. A single search could match far more people than one reply should hold, so he needs a way to hand results out a portion at a time.

The mcp-builder skill's SDK v2 guide in anthropics/skills gives a pagination pattern for MCP list and search tools. They accept `limit` and `offset` and report where the next page begins. The page object carries `total`, `count`, `offset`, the items themselves (`users` in the example), `has_more`, and `next_offset`, which appears only when results remain:

```typescript
const page = {
  total: data.total,
  count: users.length,
  offset,
  users,
  has_more: hasMore,
  ...(hasMore ? { next_offset: nextOffset } : {})
};
```

A caller reading Femi's directory passes `next_offset` back as `offset` to fetch the following portion.